**My understanding is that scANVI is for when you have cell type annotations and scVI is for when you don't. Does the scvi-tools skill in Anthropic's bio-research plugin agree?**

It does. The skill's quick decision tree starts from the need to integrate scRNA-seq (single-cell RNA sequencing) data and splits on one question, which is whether cell type labels exist. With labels, it points to scANVI and the reference file `references/label_transfer.md`. Without labels, it points to scVI and `references/scrna_integration.md`. This matches the skill's model selection guide, where scVI is listed for unsupervised integration, differential expression and imputation, and scANVI is listed for label transfer and semi-supervised integration.